A developer tidying his editor configuration has already uninstalled the Claude Code extension from VS Code. Scrolling through his VS Code preferences, he still sees leftover lines that begin with `claudeCode.`, such as `claudeCode.initialPermissionMode`.

Those lines remain because uninstalling the Claude Code VS Code extension doesn't remove the `claudeCode.*` settings from the VS Code user settings. They are removed by hand:

1. Open the Command Palette with `Cmd+Shift+P` on Mac or `Ctrl+Shift+P` on Windows and Linux.
2. Run **Preferences: Open User Settings (JSON)**.
3. Delete the `claudeCode.*` lines.

These VS Code user settings are separate from `~/.claude/settings.json`, a Claude Code file that also survives the uninstall and that the Claude Code CLI reads.